**Q: My understanding is that projects in the new projects experience get their own types in the beta Analytics API. True?**

That's correct. `BetaAnalyticsSessionProjectActivity` holds per-project activity data for a given day, specifically for projects in the new projects experience. It is a separate object from `BetaAnalyticsProjectActivity`. Two string types share the same `SessionProject` prefix:

```
BetaAnalyticsSessionProjectGroupBy = "rbac_group_id" or "user_id"
BetaAnalyticsSessionProjectStatus = "active" or "archived"
```

The first is the dimension to group project activity by, either `"rbac_group_id"` or `"user_id"`. The second is the project status, which can be `"active"` or `"archived"`.